**Do sellers' photos get relabeled on upload?**

A used bicycle marketplace sends sellers' photos to Claude to measure resolution and brightness with code. Its developer wonders whether a photo that passes through Anthropic's storage picks up a label saying Claude supplied it.

It does not. On the Claude API, C2PA Content Credentials (signed origin manifests in file metadata) are applied to supported files that Claude produces in the code execution sandbox. A file uploaded through the Files API is stored as-is, including any credential it already carried. In the Python SDK:

```python
photo = client.files.upload(file=Path("bike.jpg"))

response = client.messages.create(
    model="claude-opus-5-6",
    max_tokens=4096,
    messages=[{"role": "user", "content": [
        {"type": "text", "text": "Report this photo's resolution and brightness"},
        {"type": "container_upload", "file_id": photo.id},
    ]}],
    tools=[{"type": "code_execution_20250825", "name": "code_execution"}],
)
```

The stored `bike.jpg` is neither signed by Anthropic nor stripped.